Partway through grading a batch of secondhand camera listings, a marketplace's agent runs a sandbox script that asks Claude, with another company's key, to classify each lens description. The agent can't set prices until the answer comes back, so the call can't wait for a nightly job.

For a Claude Managed Agents (beta) `limited` cloud sandbox, a Claude API call whose result the agent needs during the session is replaced with a custom tool. The marketplace's application runs the tool, so the API call happens outside the sandbox. The tool stays narrow, here covering lens classification alone, and the application checks its input.

Putting the marketplace's own API key or access token into the script is not an alternative, because the agent's tool settings, approvals and budget do not apply to calls that sandbox code makes with such a credential.